A product lead at a small software firm is about to pitch her team on building with Claude, and a colleague asks whether any real businesses already do so, especially in security. She wants a list she can point to. Anthropic keeps one on claude.com: the "Powered by Claude" page, at claude.com/partners/powered-by-claude. It describes itself as "A curated list of businesses that use Claude to build better, faster, and safer." Each entry gives a short description of a company and one or more categories. For her security-minded colleague, she can point to Trail of Bits, Uptycs and Vanta, all three tagged Cybersecurity. Triple Whale, filed under Business intelligence, shows a use outside that field.